**Q: A memory has been edited five times this week. If I fetch it by ID, which of the five do I get?**

You get the most recent one. In Claude Managed Agents memory stores (beta), retrieving a live memory always returns its latest version, with the full content. In Python:

```python
retrieved = client.beta.memory_stores.memories.retrieve(
    mem.id,
    memory_store_id=store.id,
)
print(retrieved.content)
```

The earlier edits exist as memory versions, which are immutable snapshots with `memver_...` IDs created on every mutation. Reach them through the version endpoints: `client.beta.memory_stores.memory_versions.list()` shows the history newest first, and `client.beta.memory_stores.memory_versions.retrieve()` adds a version's full `content`. These endpoints return only the retained history, so versions older than 30 days might be gone unless they're among a live memory's recent versions.